Questions about places in the United States, whatever field they come from, can be researched with a geospatial tool that returns its answers as map and table datasets. The tool draws those answers from the physical world, according to its own description. It is called MAIA, it presents itself as "the geospatial research engine," and it appears in the Claude marketplace on claude.com with an option to add it to Claude.